Cloud engineer Noor sees two different failures when Claude works with her team's AWS account from Slack. One is an HTTP 502 starting with "injection failed". The other is a 404. She needs to know where to look for each.

In Claude Tag's federated agent access, a 502 whose reason begins "injection failed" usually means the token exchange was refused by AWS, Google Cloud, or the organization's authorization server. Noor's connection is an AWS role, so for that error AWS most likely refused the exchange.

The 404 has another origin. Responses from a gateway or from the cloud API itself are passed to Claude unchanged, carrying whatever status the other side sent. Noor should read that 404 as the AWS API's own answer to the request.